The `/statusline` command in Claude Code can remove the status line, the custom bar at the bottom of the interface, as well as create it. Run it and ask it to remove or clear the status line; any of the requests below works. As an alternative, open your settings.json and manually delete the `statusLine` field.

```text
/statusline delete
/statusline clear
/statusline remove it
```